A travel-booking agent moves long conversations among several Claude models, and its developer has started one spreadsheet per cloud platform to track which moves keep Claude's earlier reasoning. One list is enough. Under preserved thinking, the feature that decides which returned thinking blocks a model can use, model switches behave identically on every platform.

What needs care is a history with several authors. Check each model that contributed thinking blocks separately against the destination model. Suppose a conversation ran on Claude Opus 5.5, then Claude Haiku 5.5, and now moves to Claude Sonnet 5.5. Sonnet 5.5 can't read the Opus 5.5 blocks, but it does read the Haiku 5.5 blocks. The API drops unreadable blocks for that request without an error, so keep sending the whole conversation.

Moving to another account or platform is a separate question, since some models' blocks are account-bound.